**Decision guide: can this model run with ZDR in my Amazon Bedrock account?**

Zero data retention (ZDR) for end customers on Amazon Bedrock relies on the account's retention mode being `none`, which blocks any model that would store requests or responses. Check each Claude model that you use before you change the mode. The check is the request under "Check a model's effective mode and allowed modes" in AWS's data retention guide, and only the `bedrock-mantle` endpoint has it. Its `allowed_modes` value lists the modes that the model allows. Skip all of this for an account or project that serves Claude Fable: keep its mode and contact your Anthropic account team.

| What the check shows | What it means | What to do |
| --- | --- | --- |
| `allowed_modes` includes `none` | The account can use the model with ZDR. | Continue to setting the mode. |
| `allowed_modes` lacks `none` | This model stops the change. | Keep the current mode and contact your Anthropic account team. |
| The model isn't found | Bedrock might offer it only on `bedrock-runtime`. | Set the mode, then test the model. |

The third row leads to a second decision. Once the mode is `none`, send a test request to each model that the check missed:

* **Bedrock answers:** The model works with ZDR in this account.
* **Bedrock returns a `ValidationException` about the retention mode:** Put the earlier mode back and get in touch with your Anthropic account team.

Because the second outcome requires the earlier mode, note it before the change. On `bedrock-runtime`, this command displays it:

```bash
aws bedrock get-account-data-retention --region us-east-1
```